**Q: We use Claude Platform on AWS. Can I create an environment by pointing my usual Anthropic-API-key curl command at it?**

Both the host and the authentication change. On Claude Platform on AWS, the beta Create Environment call is a POST to `https://aws-external-anthropic.$AWS_REGION.api.aws/v1/environments`, signed with AWS Signature Version 4 (SigV4) using your AWS credentials instead of an Anthropic API key. In curl, the signing comes from `--aws-sigv4` and `--user`:

```bash
curl https://aws-external-anthropic.$AWS_REGION.api.aws/v1/environments \
    -H 'Content-Type: application/json' \
    -H 'anthropic-version: 2026-10-21' \
    -H 'anthropic-beta: managed-agents-2026-04-01' \
    --aws-sigv4 "aws:amz:$AWS_REGION:aws-external-anthropic" \
    --user "$AWS_ACCESS_KEY_ID:$AWS_SECRET_ACCESS_KEY" \
    -H "x-amz-security-token: $AWS_SESSION_TOKEN" \
    -H "anthropic-workspace-id: $ANTHROPIC_AWS_WORKSPACE_ID" \
    -d '{"name": "python-data-analysis"}'
```

`$AWS_REGION` appears twice, once in the hostname and once in the signing string, and the service name in that string is `aws-external-anthropic`.